Error handling for structured outputs on Claude Sonnet 5.6 should cover two failures. One comes from the API during compilation of your JSON output schema and carries status 429 or 529, and the right reaction is a retry. The other is a JSON parse error raised in Python or TypeScript code, which you should catch. The SDK method that can raise it in those two languages is `client.messages.parse()`.